A build script at Kenji's company already holds tool inputs as a JSON object, and he has been splitting it into separate key and value pairs by hand to test an MCP server. The MCP Inspector CLI accepts the object whole through `--tool-args-json`, which skips `key=value` parsing:

```bash
mcp-inspector --cli node build/index.js --method tools/call --tool-name mytool \
  --tool-args-json '{"zip":"10001"}'
```

This sends the string `"10001"` rather than a number. Two limits apply. First, `--tool-args-json` and `--tool-arg` are mutually exclusive, so a run uses one or the other. Second, conversion against the tool's input schema still happens for string values. A string remains a string only if the schema types that property as a string or doesn't declare it at all, so Kenji should check how `zip` is declared.